**What exactly is Claude Science? I keep seeing the name.**

Claude Science is an application from Anthropic for every digital step of life science. Anthropic's Claude Science product guide lists it as in beta. The guide frames the application as Anthropic's answer to what it calls the "toil tax" on every experiment. That phrase is Anthropic's own. The scope Anthropic claims for the product is broad within its field: it is described as covering each digital step of life science work, and the guide adds that it is built to run next to the scientist's data.